The volunteer who handles publicity for a community theater needs a poster for the spring play. It has to be a finished file that she can print or post, with nothing moving or clickable.

In the Claude marketplace, the Document Skills plugin includes canvas-design, a skill that creates visual art in .png and .pdf documents using design philosophy. Those are the two file formats that its description names.

The description tells Claude when the skill applies: "You should use this skill when the user asks to create a poster, piece of art, design, or other static piece." A theater poster is the first case on that list, and it is static. The volunteer asks Claude to create the poster, which is the kind of request canvas-design is meant for.